Before committing to any code, a freelance integrator wants to see which fields Zoom's GraphQL schema offers for webinars and try a few queries by hand. The Zoom plugin's GraphQL reference describes the tool for this: the Zoom GraphQL Playground, at https://nws.zoom.us/graphql/playground.

The Playground provides an interactive query editor with auto-complete and syntax highlighting, a query history, embedded documentation, and a schema explorer. She can browse the schema, draft a query with auto-complete, and find earlier attempts in the history. One condition applies: the Playground requires beta access, because the Zoom GraphQL API is in beta. The signup link in the reference is https://beta.zoom.us/key/GRAPHQL.